A single bucket cannot serve two regions under the Claude API's customer-owned storage control, and the control needs a bucket in one region or more for as long as it is on. To assign one, the caller gives `project_number` and `bucket_name` under a region code such as `eu`; `null` removes a region's bucket, and unlisted regions are unchanged. The beta Update Google-Managed Project Data Controls endpoint enables the control or edits it through `storage` with `type: "enabled"` and the optional `buckets` map.

```json
{
  "storage": {
    "type": "enabled",
    "buckets": {
      "eu": { "project_number": "123456789012", "bucket_name": "my-eu-bucket" },
      "us": null
    }
  }
}
```